After an energy utility merged two departments, a script removed a batch of obsolete plugins. Most disappeared, including one built by an analyst who resigned last year, but three came back with `400`.

The difference is the marketplace, the collection that holds each plugin. In the Claude Enterprise Plugins API, `DELETE /v1/organizations/plugins/{plugin_id}` works on any plugin in a `manual` marketplace, and that covers a member's plugin even after the member has left. A plugin in a marketplace synchronized from Git returns `400`. To get rid of those three, remove them from the repository, or remove the marketplace in claude.ai.

A successful delete, which is permanent, takes related data with it. An organization-owned plugin loses its installation settings (who can use it). A member-owned plugin has its shares withdrawn, and its owner no longer sees it either.